`authentication_error` with HTTP status `401` and the message `Authentication failed` is an opaque response to a failed Workload Identity Federation exchange, the step where a workload trades its identity token for a Claude API access token. The error does not state why the token was denied. Open `https://platform.claude.com/keys/workload-identity?tab=history` in the Claude Console to read the deny reason. If the workload uses SPIRE, compare SPIRE Server's `jwt_issuer` setting with the URL registered as the federation issuer, since a difference between them is the most common SPIRE-side cause.